**A conversation on a new engineer's first day with Claude Platform**

"Our manager asked for 'something with Claude for customers,'" Priya said. "Where would I even begin?"

Tomás opened the Claude Platform documentation. "Anthropic has written detailed production guides for five common use cases. You have legal summarization, content moderation, commerce agents, customer support agents and ticket routing. The last three sound closest to your request, so find out which one she means."

"Aren't ticket routing and a support agent the same thing?"

"They solve different problems. The ticket routing guide gives best practices for classifying support tickets with Claude and sending them to the right place, even in large volumes. The customer support agent guide is about chatbots, the intelligent, context-aware kind, built with Claude to make support interactions better. One deals with where a request goes, and the other deals with the conversation a customer has."

"She also mentioned helping people buy things."

"Then look at the commerce agent guide. It shows how to build shopping agents and merchant agents, and you begin from an open-source blueprint."

"What does the blueprint run on?"

"The Messages API, the Claude Agent SDK and Claude Managed Agents. It works on each of them."

Priya drafted a note to her manager with three questions. Should Claude sort the ticket queue, which points to ticket routing? Should it chat with customers who need help, which points to the customer support agent guide? Or should it act as a shopping or merchant agent, which points to the commerce agent guide and its blueprint?